One difference between extension-level and account-level inbound block rules in Zoom Phone is the suffix on the granular OAuth scope. Account rules are listed only as `:admin` or `:master`, whereas extension rules are also listed with no suffix at all. According to the partner-built Zoom plugin in anthropics/knowledge-work-plugins, the extension scopes with this third, bare form are `phone:write:extension_inbound_block_rule` for adding a rule, `phone:delete:extension_inbound_block_rule` for deleting one, and `phone:read:list_extension_inbound_block_rules` for listing an extension's rules.